It is the last week of the quarter and Olivia has nine customer calls scheduled. She asks Claude to prepare her for all of them and wonders whether it will try to research every one in depth or trim some without telling her.

She is using the weekly-prep-brief skill from the partner-built Common Room plugin in Anthropic's knowledge-work-plugins repository. Its briefing guide has an edge case for 7+ meetings in a week. In that case Claude is told to ask the rep which approach to take: prioritize full research for specific accounts, or run abbreviated prep for all of them. The default is full research for strategic accounts, which the guide describes as large accounts with high ARR (annual recurring revenue). With nine calls, Olivia is past the threshold of seven, so the guide has Claude put that choice to her.